**Q: Rejected someone in Greenhouse by mistake. Can Claude undo it?**

According to its Claude marketplace listing, the official Greenhouse MCP server lets Claude both reject and unreject, with the right reason. That server is the connector between Claude and a Greenhouse recruiting workspace, and unrejecting belongs to the group of functions the listing calls "Applications and pipeline."

The rest of that group covers the path through hiring. Claude can see every application by job and stage, move candidates forward, convert prospects, and record hires. The close and rejection reasons set up in Greenhouse can also be looked up through the same server.